**Managed Agents** is the label that the Claude Console's **Usage** page gives to usage of the Anthropic-managed service account when **Group by** is set to **API key**. The same page's **Account** filter lists this account by its `svac_...` ID. It covers Claude Managed Agents (beta) sessions started with a workspace key or by a deployment. You won't find the account in the list of service accounts you created, and the Admin API's service account endpoints don't return it.